**Hidden-output note sent as a turn-scoped system message (beta)**

A turn-scoped system message is a `role: "system"` entry in `messages` with `clear_at: "next_user_message"`. It is a beta feature of the Claude API and requires the `mid-conversation-system-clear-at-2026-08-21` header. Send one after every tool output that your UI hides, so that Claude Fable 5.1 doesn't run commands to "show" the user results that never appear:

```text
Only you see that command's output — the user's terminal shows at most a few lines of it. If the user needs to read any of it, put it in your reply.
```